**Null status after an EFS offboarding step: did we break something?**

*Asked by an account operations analyst:* A colleague took a departing customer off Enterprise Frontier Safeguards (EFS), and now `programs.efs` reads `null`. What could they have done, and what else counts as offboarding?

*Answer:* A platform that provides EFS to its customers has three offboarding actions. It can shift the customer's traffic, take off the eligibility mark, or delete the user profile. Your symptom fits the second one: after you remove the mark, a `null` value in `programs.efs` is expected. If nobody removed it, treat the case as a customer with no status instead. A deleted profile looks different. When you retrieve the profile named in a status change event and get a 404 error, the user profile was deleted.